# Questions from a developer moving a terminal prototype into Python

**My prototype streams from the `ant` CLI. What does it look like in code?**

The prototype relies on the `--stream` flag of `ant messages create`:

```bash
ant messages create --stream \
  --model claude-opus-5-6 \
  --max-tokens 1024 \
  --message '{role: user, content: "Hello"}'
```

In the Anthropic Python SDK, the same Claude Messages API request opens a `with` block and loops over `text_stream`:

```python
import anthropic

client = anthropic.Anthropic()

with client.messages.stream(
    max_tokens=1024,
    messages=[{"role": "user", "content": "Hello"}],
    model="claude-opus-5-6",
) as stream:
    for text in stream.text_stream:
        print(text, end="", flush=True)
```

**I want a panel that shows Claude's thinking. Which `display` value supplies text for it?**

Use `display: "summarized"`. Thinking streams as `thinking_delta` events, and with that value their `thinking` field holds a summary:

```json
{
  "type": "content_block_delta",
  "index": 0,
  "delta": {
    "type": "thinking_delta",
    "thinking": "Let me solve this step by step..."
  }
}
```

With `display: "omitted"`, the events still come, one or more for each `thinking` block, but the string is empty in all of them.

**Will the panel fill in live on Claude Opus 5.6?**

No. Claude Opus 5.6 and Claude Sonnet 5.6 don't stream summaries during thinking. If a block gets a summary, it shows up after that block's thinking is over. The panel needs a waiting state and must tolerate blocks that never receive a summary.

**How does my client avoid giving up during that wait?**

Count the empty `thinking_delta` events as progress. On those two models, a timeout that looks only for visible text can expire while Claude is still thinking.